**Q: The only ad platform I see listed for `ad-manager` in the Claude Small Business plugin is TikTok Ads. Am I stuck if I advertise somewhere else?**

No. Other ad platforms are reached through `build-connector`, the plugin's skill for connecting Claude to a tool that doesn't have an official connector yet.

As for `ad-manager` itself, it shows what your ads are earning and what they are wasting, suggests changes, and makes those changes once you say yes. Its default tools are Canva, HubSpot, Intuit QuickBooks, Shopify, Square and TikTok Ads. Both skills are included when you add the plugin on a Pro, Max, Ultra, Team, or Enterprise plan.